Priya copied a set of token thresholds from an example notebook into her insurance-claims agent. Now the conversation gets summarized long before any old tool output is dropped, which is not the division of labor she wanted.

This is a tuning problem. On the Claude API, tool-result clearing drops old tool output, compaction summarizes the conversation, and the memory tool saves notes outside the context. Getting the three to split the work usefully takes experimentation against her own workload. The clearing edit, `clear_tool_uses_20250919`, exposes `trigger`, `keep`, `clear_at_least` and `exclude_tools`; the compaction edit, `compact_20260112`, has its own `trigger`. The Claude Cookbook's March 20, 2026 demo enabled them with the betas `context-management-2025-06-27` and `compact-2026-01-12`, and its values were chosen for visibility, not production. Priya can run her agent under a handful of configurations, plot context size per turn side by side, and compare task quality, latency and token spend.